`anthropic-user-profile-id` is a request header whose use depends on the message being read through the beta Safety Cases API on Claude Platform, with a key that is able to read user-profile messages (some Enterprise Admin API keys, in some organizations). For a message that has a user profile, the header carries that profile's ID; leaving it off, or sending a different profile's ID, yields a 404 error. For every other message the header stays out of the request, and including an ID there also yields a 404.